Retiring a Slack workspace from Terraform doesn't reset its Claude Tag configuration (beta API, Claude Enterprise only); the destroy just ends management. A reset needs an earlier apply that clears the stored values. Expect side effects from it, as losing the stored `enabled` value can switch Claude on or off for the whole workspace, and a restricted runner pool makes the apply fail. The change to apply is `settings = {}` on `anthropic_beta_claude_tag_slack_workspace`.